To put a diagram from a Claude conversation into notes or slides, hover over it and pick "Copy as image" from the options that show up in the corner. That snapshot is the right move most of the time. Someone who wants the source code instead chooses "Download as SVG" or "Download as HTML." These are the save options for Claude's inline visuals, which every plan can use during the beta in the desktop apps and on claude.ai in a browser, with mobile not yet supported.